**One Claude Opus 5.6 response invoked a server tool and one of my client tools together. What's allowed in the message I send back?**

Only `tool_result` blocks. When a response from Claude Opus 5.6 calls server and client tools together, your reply must contain nothing else, or the Messages API request returns a 400 error. A text block placed beside the results would break that rule.

If your loop was built on Claude Opus 5.5, you may have rarely seen this response shape, because Claude Opus 5.6 combines server and client tool calls more often than Claude Opus 5.5 does. Check the code that assembles your reply and confirm that it emits only `tool_result` blocks for these mixed responses.